A network engineer maintains the settings that send his company's Claude Desktop traffic through a gateway. The key names look current, but some values use older forms, such as headers written as one long string.

Claude Desktop v1.40609.0 (2026-08-27) deprecated several managed-configuration values, accepted until October 7, 2026, 12:00 PM Pacific Time. For `inferenceGatewayAuthScheme`, the value `sso` is replaced by `inferenceCredentialKind: "interactive"`, and `auto` is handled by removing the key, since `bearer` is the default. Header maps written as strings or lists in `inferenceCustomHeaders`, `otlpHeaders`, `otlpResourceAttributes` and `bootstrapHeaders` must become JSON objects. The tool-permission value `ask-session` must become `ask` wherever it appears: in `builtinToolPolicy`, `managedMcpServers[].toolPolicy` and `orgPluginSettings[].tools[].permission`.